**Q: I figured Claude Code's process wrapper was only for background stuff. My agent team opens teammates in tmux panes that I can type into, so those skip the launcher, don't they?**

They go through it, provided you run Claude Code v2.1.210 or later. `CLAUDE_CODE_PROCESS_WRAPPER` names a corporate launcher that Claude Code runs in front of the processes it starts from its own binary. The split-pane teammate sessions that agent teams start in tmux or iTerm2 are interactive rather than background processes, but Claude Code launches them from its binary, so the launcher covers them.

The session processes that Remote Control starts are covered too, with the same v2.1.210 requirement. That is higher than the v2.1.208 minimum for the variable itself. Windows ignores the variable entirely.